**First week with LLM APIs. I have the OpenAI Python SDK installed and a Claude key in my environment. Where does the key go, and where's the answer in the response?**

Pass the key to the `OpenAI` constructor along with the Claude API base URL. Anthropic's OpenAI SDK compatibility layer then accepts an ordinary Chat Completions call that names a Claude model:

```python
import os

from openai import OpenAI

client = OpenAI(
    api_key=os.environ.get("ANTHROPIC_API_KEY"),
    base_url="https://api.anthropic.com/v1/",
)

response = client.chat.completions.create(
    model="claude-opus-5-6",
    messages=[
        {"role": "system", "content": "You are a helpful assistant."},
        {"role": "user", "content": "Who are you?"},
    ],
)

print(response.choices[0].message.content)
```

The key is a Developer API key from the Claude Console, and the reply text sits in `response.choices[0].message.content`. A personal or service account key scoped to the organization also needs the `anthropic-workspace-id` header on every request.